**How often an MCP tool should send progress updates**

Progress updates, the short messages in which an MCP tool says how far along it is, should be sent well under five minutes apart. The figure comes from Claude Code's idle timeout, the time a tool may go without an update before its call is ended. The default is five minutes over HTTP and 30 minutes over stdio. Staying comfortably inside the shorter value means the tool won't time out over either kind of connection.